An interactive fiction game streams Claude's narration to players, and the developer wants a tight time limit on just that call. His first try passed a Guzzle client as `'transporter'` on the request and had no effect. His second try made the whole scene arrive in one lump.

In the Claude API PHP SDK, a per-request timeout for `createStream()` goes through `'streamingTransporter'`, since `'transporter'` is ignored there. The array he passes as `requestOptions:` on the call should be:

```php
use GuzzleHttp\Client as GuzzleClient;

$requestOptions = [
    'streamingTransporter' => new GuzzleClient(['timeout' => 5.0, 'stream' => true]),
];
```

The `'stream' => true` setting explains the lump. If it is missing, nothing is delivered until the complete response has come in, and the timeout then applies to the entire stream. With the setting present, the five seconds bound only the wait for the response to start.